**Q: In a Zoom OAuth callback that uses state and PKCE, I trade the code for tokens first and validate afterwards. Correct order?**

It's the other way round. The Zoom plugin's state + PKCE example, in Anthropic's knowledge-work-plugins repository, validates `state` before anything else:

```javascript
app.get('/callback', async (req, res) => {
  const { code, state } = req.query;

  if (state !== req.session.oauthState) {
    return res.status(403).send('CSRF detected');
  }

  const code_verifier = req.session.pkceVerifier;
  const tokens = await exchangeCode(code, code_verifier);

  delete req.session.oauthState;
  delete req.session.pkceVerifier;
});
```

When the returned `state` differs from `req.session.oauthState`, the route answers HTTP 403 with "CSRF detected" (CSRF being Cross-Site Request Forgery) and no exchange happens. On a match, the authorization code is exchanged for tokens along with the stored PKCE `code_verifier`. The route finishes by deleting both `req.session.oauthState` and `req.session.pkceVerifier` from the session.